**Slack incoming webhook for Claude Agent SDK notifications (Python)**

A Slack incoming webhook URL, of the form `https://hooks.slack.com/services/YOUR/WEBHOOK/URL`, is the destination when a Claude Agent SDK `Notification` hook forwards notifications to a Slack channel. Create the URL by adding an app to your Slack workspace and enabling incoming webhooks. The hook POSTs JSON whose `text` is the notification's message prefixed with `Agent status:`.

```python
import asyncio
import json
import urllib.request


def _send_slack_notification(message):
    data = json.dumps({"text": f"Agent status: {message}"}).encode()
    req = urllib.request.Request(
        "https://hooks.slack.com/services/YOUR/WEBHOOK/URL",
        data=data,
        headers={"Content-Type": "application/json"},
        method="POST",
    )
    urllib.request.urlopen(req)


async def notification_handler(input_data, tool_use_id, context):
    try:
        await asyncio.to_thread(_send_slack_notification, input_data.get("message", ""))
    except Exception as e:
        print(f"Failed to send notification: {e}")
    return {}
```